The logo guidelines of S&P Global's funding-digest skill, part of its partner-built plugin in anthropics/financial-services, set how company logos are stored and shown. Claude saves each to `/home/claude/logos/[company-name].png` as a 128×128 PNG with a transparent background. On the slide, logos appear 0.35"–0.5" tall because they are accents, not focal points. Logo styles should never be mixed randomly: if most companies resolve to brand icons, the few initial-based fallbacks should blend in naturally.